# Design note: an artifacts panel built on Compliance API setting updates

This note describes a dashboard panel that shows changes to a Claude organization's artifact and Claude Data settings. Its input is the `updates` array of `ClaudeOrganizationSettingsUpdated` activities from the Compliance API endpoint `GET /v1/compliance/activities`. The panel has three groups, each keyed on the update's `type`.

## Creating artifacts

Anthropic's built-in Artifact types include Whiteboards and Sheets. Each has an organization setting that lets members create it, so the panel gives them separate rows: `artifact_type_whiteboard_enabled` and `artifact_type_sheets_enabled`.

## Artifacts installed as apps

One setting lets members install artifacts as apps in Claude Desktop, and its changes arrive as `artifact_install_as_app_enabled`. A second setting concerns what happens after installation: it lets installed artifact apps ask members for desktop features, such as notifications and keyboard shortcuts. The object for that change is `ArtifactAppPermissionsEnabled`, and the string to match in `type` is `artifact_app_permissions_enabled`.

## Claude Data

`claude_data_live_sharing_enabled` follows the live sharing setting, with which a member can show an artifact's viewers results from the member's own connection. `claude_data_certified_queries_enabled` follows the certified queries setting, with which members mark queries as trusted for Claude to reuse.

## Storage and display

All six update types carry booleans in `current_value` and `previous_value`, and both fields are optional and nullable. The panel therefore stores true, false and null as three distinct states. For live sharing, a null `previous_value` is labeled "default applied", since it means the setting had not been set for the organization.